**Q: I want traffic to my MCP server to rise smoothly from 50 to 500 calls per second. I assume the Inspector's ramp option increases the rate continuously?**

It climbs in stairs. In the MCP Inspector CLI, `--load-ramp <from>:<to>:<sec>` builds `sec / --load-step-duration` stages, with levels spaced evenly from `from` to `to`, both included. Stairs give each level enough time to be measured and a summary row of its own.

```bash
mcp-inspector --cli <server> --method tools/call --tool-name search \
  --tool-arg query=mcp --load --load-ramp 50:500:120 --load-step-duration 10 \
  --load-step-by rate --load-concurrency 200 --load-max-p99 250 --load-stop-on-breach
```

That run goes from 50/s to 500/s over two minutes in 10-second stairs, using 200 workers, and stops at the first stage whose p99 latency tops 250 ms.